At a six-person design studio, Hannah keeps the books and watches what the developers consume on the studio's Team plan. One developer mentioned that a mode he likes in Claude Code adds a little usage every time Claude calls a tool, and Hannah asked whether the studio pays for that extra.

The mode is auto mode, and the extra comes from its classifier, which uses a small number of additional tokens per tool call. Tokens are the units of text that a model processes. In the Claude changelog, Anthropic said that as of August 7 it no longer charges Claude Code users on Pro, Max, and Team plans for that overhead. The classifier still uses the tokens; what ended was the charge for them on those three plans. Hannah's studio is on Team, so from August 7 the classifier's overhead is not charged to its Claude Code users.